Knowing a new leaf version's field list is only half of what your own code needs to keep checking Access Transparency events. It must also apply the rule for choosing which entries to rebuild for each event served. Both have to be in place before your organization's transparency log (beta, read through the Compliance API) begins writing that version. This responsibility falls on anyone who runs a self-maintained verifier instead of Anthropic's `axt-verify`.